**Q: I've always treated Zoom's `role:master` as the bigger scope, with extra role APIs that `role:write:admin` doesn't get. True?**

That isn't how the two are listed. In the classic OAuth scopes reference bundled with the Zoom plugin's `oauth` skill (anthropics/knowledge-work-plugins), both scopes have the same eight associated APIs: Create a role, Update role information, Delete a role, Assign a role, Unassign a role, List roles, List members in a role and Get role information. The difference is in what they apply to. `role:master` is described as "View and manage sub account user roles", while `role:write:admin` is described as "View and manage all user roles".